# Bug report: Claude is never offered my typing action (TypeScript)

**Setup.** Anthropic TypeScript SDK, browser toolset (beta), model `claude-opus-5-6`. The driver is a subclass of `BetaAbstractBrowserToolset20260801` that implements `navigate`, `screenshot`, `left_click` and a typing action. It doesn't override `execute`.

**Observed.** Navigation and screenshots work. Clicking and typing are sent to the API as disabled. One stray call to `left_click` came back as an error, and the run kept going.

**Diagnosis.** The SDK concluded that both members were unimplemented. Disabling is its standard treatment of a member that the subclass lacks, and the error followed by a continued run is its standard reply if such a member is called. There were two separate causes:

1. `left_click` was declared as an arrow-function field. The TypeScript SDK looks for members on the class prototype, so members have to be ordinary methods.
2. The typing action was named `type`. A TypeScript driver spells that member `type_`.

**Fix.** Both were rewritten as methods, the second under the name `type_`. Each takes the call context and its typed input, and the input types (for example `BetaBrowserNavigateInput`) are imported from `@anthropic-ai/sdk/resources/beta`.

**Rejected workaround.** Overriding `execute` also changes which members are sent as disabled, but it makes the SDK count every member as implemented, including those the browser can't serve.

**How to verify.** After a click, Claude should read a brief confirmation such as `Clicked.`, with any line the member returned following in a separate text block. The members that already worked should look unchanged: `screenshot` (like `zoom`) yields one image block, and `navigate` yields `Navigated to {url} — {title} (HTTP {status})`. A string member such as `get_page_text`, once added, shows its string, or `(empty)` when the string is empty.